Clerks at a print shop start a file-preparation assistant from the counter computer and can't tell whether it is talking, working or done. The developer has been guessing with a fixed timer.

The event stream of a Claude Managed Agents (beta) session answers all three questions through `event.type`. The quickstart's Python SDK loop runs after the stream from `client.beta.sessions.events.stream(session.id)` is open and the user message has been sent:

```python
for event in stream:
    match event.type:
        case "agent.message":
            for block in event.content:
                if block.type == "text":
                    print(block.text, end="")
        case "agent.tool_use":
            print(f"\n[Using tool: {event.name}]")
        case "session.status_idle":
            print("\n\nAgent finished.")
            break
```

An `agent.message` event carries the agent's words, so the loop prints `block.text` for each `text` block in `event.content`. An `agent.tool_use` event names the tool in `event.name`. A `session.status_idle` event means the agent has finished, so `break` replaces the timer.